# Worked example: one alert from trigger to resolve in PagerDuty Events API v2

This example follows the endpoint reference of the pagerduty-api skill, part of the pagerduty plugin in Anthropic's claude-tag-plugins repository. A monitoring system detects high latency on a database and reports it through `POST /v2/enqueue`, the endpoint that triggers, acknowledges or resolves an alert.

**Step 1: trigger.** The system picks a severity for the event. The `severity` field accepts four values, which are `critical`, `error`, `warning` and `info`, and this event uses `critical`. The system also sets a `dedup_key`, a value that is unique per incident.

```json
{
  "routing_key": "<32-hex-char integration key>",
  "event_action": "trigger",
  "dedup_key": "<key for this incident>",
  "payload": {
    "summary": "Brief text shown in PD UI",
    "source": "Hostname or system identifier",
    "severity": "critical",
    "component": "database",
    "class": "high_latency"
  }
}
```

The endpoint returns HTTP `202` with a body of this form:

```json
{"status":"success","message":"Event processed","dedup_key":"..."}
```

**Step 2: acknowledge.** The second event is much shorter, because an `acknowledge` event requires only `routing_key`, `event_action` and `dedup_key`. It repeats the key from step 1, since events that share a `dedup_key` are grouped together.

```json
{
  "routing_key": "<32-hex-char integration key>",
  "event_action": "acknowledge",
  "dedup_key": "<key for this incident>"
}
```

**Step 3: resolve.** Once latency recovers, the system sends the same three fields to the same endpoint with `event_action` set to `resolve`. A `resolve` event has the same minimal requirements as an `acknowledge` event, so the `payload` object and its severity need not be sent again.